**Parsing messages out of Claude telemetry**

Code that reads messages from a Claude API or Anthropic SDK span should parse a JSON string and expect message parts, not Anthropic content blocks. The format comes from the OpenTelemetry GenAI conventions, and every content block yields exactly one part. A response holding a `text` block, for instance, shows a `text` part. This conversion defines the spans' message attributes for Messages API traffic and for Claude Managed Agents message events, `agent.message` among them.